A frontend developer wanted to avoid duplicating packages, so his tool placed a shortcut named `node_modules` at the top of a generated Claude Code plugin folder, pointing to a shared folder elsewhere on the disk. The install now fails.

His marketplace entry is a `command` plugin source, where a shell command prints the plugin directory, with `"mode": "link"`, which loads files in place instead of copying them. Two link-mode rules apply here. First, the install fails if a top-level entry of the printed directory is a symlink that points outside that directory. Second, Claude Code skips the Node.js package dependency install in link mode, so deleting the shortcut would leave the plugin without its packages.

The fix is to have the tool print a directory that already contains `node_modules` with the packages the plugin needs, and to keep any top-level symlinks pointing inside that directory.